**Q: We just enabled the Compliance API for our Claude Console organization. I've had a Console Admin API key for a year, so I can use that one to pull activity records, correct?**

Plan on a new key, because the order of events matters. The Compliance API reads records for audits, and in a Claude Console organization, the key that can read activity records through it is a Console Admin API key created after the Compliance API was turned on. Your year-old key predates that and doesn't meet the condition.

Since the Compliance API is now on, have an admin create a fresh Console Admin API key, as only admins can create these organization-wide management keys. Use that key to query the Activity Feed, which is where the activity records are read.